The owner of a bicycle shop built a trade-in appraiser in which a lead agent sends one helper to look up comparable used bikes. She wants that helper's work on screen as it happens, and she currently refreshes its history every few seconds.

Claude Managed Agents (beta) runs each subagent of a multiagent session in its own thread, a context-isolated event stream, and each thread can be streamed live with `GET /v1/sessions/{sid}/threads/{tid}/stream`. In the Python SDK:

```python
stream = client.beta.sessions.threads.events.stream(thread_id, session_id=session_id)
```

Her read loop should break when `session.thread_status_idle` arrives. She then checks that event's `stop_reason` just as she would for the session-level `session.status_idle`, because idle can mean the helper is awaiting input or is paused at the session's shared budget (`budget_reached`). The SDK sets the `managed-agents-2026-04-01` beta header on this call automatically.